Comparing how several national regulators handled the same medicine is the subject of a pharmacy graduate student's thesis. He has the American and EU records, but he also wants British, Canadian and German decisions, along with the reasoning behind them.

Rhizome AI, a regulatory research plugin in the Claude Marketplace, lists five further authorities in its main datasets: the UK MHRA, Health Canada, Swissmedic, TGA, and BfArM/PEI for Germany. For this group, its listing says the datasets cover approvals, assessment reports, guidance, regulations and clinical trials. The approvals would show him the decisions, and the assessment reports are where he would look for how each product was assessed. One Canadian item sits elsewhere: Health Canada's clinical study reports (PRCI) appear only among the additional databases that Rhizome AI's Enterprise accounts can search.